A vendor sells one booking assistant to many dance studios. All chats land in a single conversation store, each studio has its own account, and background workers resume whichever chat is next using whichever account they loaded first. The team is designing the table layout before launching on Claude Haiku 5.5.

The layout needs to record which account produced each conversation, and workers need to use that account when they replay it through the Messages API. Claude Haiku 5.5 returns thinking blocks, content blocks that hold its reasoning, and these work only in the producing account or one linked to it. If a worker sends one studio's chat through another studio's unlinked account, the API drops those blocks before the model receives them. The request still succeeds, without that reasoning, so error logs won't expose the mix-up.